Finding a children's medicine label on the web is only the first step; the second is confirming it against an official copy of the label. An application on Claude Sonnet 5, Claude Haiku 4.5 or another model with a medication dosing block (`<medical_guidance>` text in the system prompt) gets this two-step lookup whenever web search is available and the block's rules call for the label. Developers should expect it to add latency and search costs. The official source that the blocks offer as their example is DailyMed.